One URL on an OAuth credential for an MCP server in Claude Managed Agents (beta) is fixed from creation onward, and Anthropic directs every token renewal to it. The correct value is the token endpoint belonging to whichever OAuth flow issued the refresh token. The field is `refresh.token_endpoint`, part of the `refresh` block whose presence on an `mcp_oauth` vault credential turns on renewal of expired access tokens. In the Python SDK:

```python
credential = client.beta.vaults.credentials.create(
    vault_id=vault.id,
    display_name="Alice's Slack",
    auth={
        "type": "mcp_oauth",
        "mcp_server_url": "https://mcp.slack.com/mcp",
        "access_token": "xoxp-...",
        "expires_at": "2099-12-31T23:59:59Z",
        "refresh": {
            "token_endpoint": "https://slack.com/api/oauth.v2.user.access",
            "client_id": "1234567890.0987654321",
            "scope": "channels:read chat:write",
            "refresh_token": "xoxe-1-...",
            "token_endpoint_auth": {
                "type": "client_secret_post",
                "client_secret": "abc123...",
            },
        },
    },
)
```